To erase a removed member's account and data from a Claude Team or Enterprise organization permanently, an Owner or Primary Owner writes to Anthropic Support. The message must be sent from the requester's own email address. It identifies the removed member by email address and states in writing that both the account and the data are to be deleted. Deletion through this Support request is irreversible.